**A task-definition event that now returns 400**

A marketing agency's tool starts each copywriting job by telling the agent what result to reach and later reads back a verdict on the work. It does this with the outcomes feature of self-hosted Claude Managed Agents 0.16.0, by sending a `user.define_outcome` event. In a test against 0.20.0, that event came back with a `400` error.

Self-hosted releases after 0.16.0 don't offer outcomes. The agency's client should put the task description in a `user.message` event and stop sending `user.define_outcome`.

Jobs already in progress need thought as well. An outcome that is still open when the upgrade happens never receives its verdict. The agency therefore lets every open outcome run to completion on the old release and starts the upgrade only after that.